A headless-browser job at a veterinary clinic chain logs in every night and scrapes the state of Claude's security controls off a web page. It breaks whenever the layout shifts. The Compliance API on Claude Platform offers the same kind of information as JSON through its Security posture endpoint, which reports an organization's current control results.

Once the Compliance API is enabled, the scraper shrinks to one `GET` request to `/v1/compliance/organizations/{organization_id}/security_posture`:

```bash
curl --fail-with-body -sS \
  "https://api.anthropic.com/v1/compliance/organizations/91012d09-e48b-438e-a489-1bebfd8fa6f9/security_posture" \
  -H "x-api-key: $ANTHROPIC_COMPLIANCE_ACCESS_KEY" \
  -H "anthropic-version: 2026-10-21"
```

The response is not paginated, so the job needs no paging loop. Each call reads exactly one organization, which means a chain with three Claude organizations makes three requests. The Compliance Access Key must cover the organization being read and hold `read:compliance_org_data` or `read:org_audit`.